**Getting a local archiving token and handling a meeting's archived files**

An archive token for local archiving of a Zoom meeting is returned by `GET /meetings/{meetingId}/jointoken/local_archiving`, operation ID `meetingLocalArchivingArchiveToken`. Retrieving or deleting the archived files of a particular meeting uses a different path that takes the meeting UUID: `/past_meetings/{meetingUUID}/archive_files`, where GET is `getArchivedFiles` and DELETE is `deleteArchivedFiles`. These operations appear under the Archiving tag in the Zoom Meetings API inventory kept by the partner-built Zoom plugin in Anthropic's anthropics/knowledge-work-plugins repository.